**The claude-docs plugin**

claude-docs is a plugin kept in Anthropic's GitHub repository anthropics/claude-tag-plugins. Its job is to connect Claude to Claude Docs. The repository holds plugins for @claude that link the agent to common SaaS services, and each service is packaged as its own plugin so that a workspace can connect exactly the services it uses. Within that arrangement, claude-docs is the plugin for Claude Docs.